An IT lead at a hospital supply company routes Claude Desktop through a gateway that his own team operates. Staff keep asking him whether they can get screen mockups and presentations out of the app, and whether they can change them afterward without moving to another tool.

The Design and Slides beta, announced in Anthropic's Claude changelog on November 19, 2026, covers this setup. It works when Claude Desktop runs through a provider the organization configures, such as Amazon Bedrock, Google Cloud, Microsoft Foundry, or a compatible gateway the organization operates. His gateway qualifies if it is a compatible one.

On version 4.16336.0 or later, once an admin has enabled the features, a user asks Claude for a design, such as a wireframe, or for a slide deck. The result appears as an artifact and can be edited directly in that artifact.